During a pub-quiz night, the host's laptop app fires a question about one big trivia compendium every minute or two. Its author wants the compendium reused between those quick calls, prefers to mark it explicitly, and has no need for it to linger afterwards.

Manual prompt caching on the Claude API with the default lifetime fits. In the TypeScript SDK, `system` becomes an array holding a text block, and that block carries `cache_control: { type: "ephemeral" }`. With no `ttl` given, the time-to-live (TTL) is 5 minutes.

```typescript
const response = await client.messages.create({
  model: "claude-opus-5-6",
  max_tokens: 16000,
  system: [
    {
      type: "text",
      text: "You are an expert on this large document...",
      cache_control: { type: "ephemeral" },
    },
  ],
  messages: [{ role: "user", content: "Summarize the key points" }],
});
```

The compendium goes into `text`. It must stay unchanged, since a single altered byte in the prefix invalidates what follows.